**When a second client approves a Managed Agents tool call first**

Another client, or an earlier run of the same process, may decide a tool call in a Claude Managed Agents session. The Python reference loop (3.11+, `anthropic` 2.19.0+) accepts the earliest answer that the server has processed, and later answers don't replace it. Confirmations lacking `processed_at` are skipped, because they are only queued and may yet be dropped. Since any sender counts, keep API keys, Claude API access tokens and self-hosted worker cloud credentials away from scripts; otherwise record the user's answer before sending it and run an `ask` call only if that record allows it. First-wins comes from `setdefault`:

```python
case "user.tool_confirmation":
    states.setdefault(event.tool_use_id, event.result)
```